Building and editing a presentation from within a chat conversation is the purpose of one Claude marketplace entry, whose short tagline reads "Build and edit presentations". The user and the connector work on the deck together in the chat. That entry is Beautiful.ai MCP, which serves as Beautiful.ai's connector for the Beautiful.ai plugin.